**Three Habits for JWT Authentication in the Zoom Windows Meeting SDK**

Apps built on the Zoom Meeting SDK for Windows authenticate with a JWT (JSON Web Token) before they can join a meeting. The authentication guide in the Zoom plugin for Claude, published in the anthropics/knowledge-work-plugins repository, recommends three practices: check the token before using it, bound the wait for authentication with a timeout while reporting progress, and clean up the SDK whether the program fails or succeeds.

The first practice is a shape check. The guide's `ValidateJWT(const std::wstring& jwt_token)` function returns false if the token has fewer than 100 characters, if its first three characters are not `eyJ`, or if it does not hold exactly two dots dividing it into three parts.

The second practice is a bounded wait. `WaitForAuthenticationWithProgress(int timeoutSeconds = 30)` loops while neither `g_authenticated` nor `g_exit` is set. Each pass drains the Windows message queue and then sleeps for 100 ms:

```cpp
MSG msg;
while (PeekMessage(&msg, NULL, 0, 0, PM_REMOVE)) {
    TranslateMessage(&msg);
    DispatchMessage(&msg);
}
```

Every 5 seconds the function prints "Still waiting..." with the elapsed time. Once the timeout is reached, 30 seconds unless the caller passes another value, it returns false.

The third practice puts teardown in one function:

```cpp
void Cleanup() {
    if (g_authService) {
        DestroyAuthService(g_authService);
        g_authService = nullptr;
    }
    CleanUPSDK();
}
```

In the guide's sample `main()`, `Cleanup()` runs when `AuthenticateSDK` fails, when `WaitForAuthentication` fails, and once more before a normal exit.